A start, a successful finish and a failure are the three moments of a download that an application reports when it runs the Claude API's browser use tool (`browser_toolset_20260801`). All three reports need an identifier and an address, sent as `download_id` and `url`. Only a finish may add `path` and `size_bytes`, and only a failure may add `error`, so a byte count does not belong on a start event. The matching `type` values are `download_started`, `download_completed` and `download_failed`, listed under `state_changes` in the result's `browser_state` block.